If a regulator is missing from the list, Anthropic's regulatory-legal plugin does not see what it publishes unless the user pastes the material in via `/regulatory-legal:policy-diff`. The reason is that the feed draws solely from listed regulators. Both the `reg-change-monitor` agent and `/regulatory-legal:reg-feed-watcher` are fed by this list. It is called the watchlist and is built in Part 1, a 2-3 minute step, of `/regulatory-legal:cold-start-interview` in the claude-for-legal repository.